Aisha maintains her agency's shared plugins on a GitLab server that the agency runs itself. Today the connection used to sync the plugin marketplace is gone, and nobody in the team chat remembers removing it.

Her administrator can query the Claude Compliance API for `gitlab_configuration_deleted` (object `GitlabConfigurationDeleted`), the activity recorded when an organization admin deletes a self-managed GitLab configuration.

```
GET /v1/compliance/activities?activity_types[]=gitlab_configuration_deleted
```

The required `gitlab_configuration_id` identifies the configuration that was deleted. The optional `display_name`, `hostname` and `port` fields, where present, help Aisha confirm that it was her server's configuration. A page of results can hold fewer than `limit` activities while `has_more` is `true`, so the administrator keeps paging until `has_more` is `false` before concluding that no deletion was recorded.